**Three kinds of 429 on the Claude API**

The Claude API answers with HTTP 429 and the error type `rate_limit_error` in several situations, and each calls for a different response.

The ordinary case is throughput. An organization has limits on requests per minute (RPM), input tokens per minute (ITPM) and output tokens per minute (OTPM), and going over any one of them produces a 429. The `retry-after` response header states how many seconds to wait before sending the request again.

The second case concerns money. Each usage tier has a monthly spend cap, and an organization that reaches it also receives 429 responses. These carry no `retry-after` header, and repeating the request keeps failing until access resumes. On the Messages API the response identifies itself: `error.details.error_code` is `enforced_spend_limit_reached`.

The third case applies to Claude Opus 5.6 and Claude Sonnet 5.6. A request can supply a JSON output schema, which describes the shape of the JSON the model should return, and compiling such schemas takes time. An organization has a share of that compilation time. Once the share is used up, the API returns a 429 with the error code `schema_compilation_rate_limit_exceeded`. The remedies are to retry later or to send fewer different schemas.

A client that reads only the status code sees these three conditions as one. Waiting helps in the first and third cases, while in the second no retry schedule succeeds until the organization's access is back.